The `setup` service renews the server certificate as well as installing the tunnel. In a Docker Compose deployment of Claude Platform MCP tunnels (research preview) with programmatic access, run:

```bash
docker compose run --rm setup renew-cert --output=dir:/data
```

The arguments after the service name take the place of its `command`, which holds the `init` arguments. Its `entrypoint` is kept, so what actually executes is `/setup renew-cert --output=dir:/data`.